**Q: Claude Code's Bash sandbox doesn't seem to be starting at all. How do I tell what's wrong and get it running?**

Match what you see to its fix:

- **`Sandboxing needs WSL2` or `Sandboxing requires WSL2`**: move to WSL2.
- **`Sandboxing is disabled for the rest of this session`**: restart Claude Code.
- **`/sandbox` shows only the Dependencies tab**: fix the reason, then restart.
- **`/status` lists `Sandbox not running`**: fix the reason, then restart.

For the last two symptoms, the order matters: deal with the underlying reason first and restart afterward. Bash sandboxing is the feature that limits where Claude's shell commands can write and which hosts (websites or servers) they can reach, and `/sandbox` and `/status` are two commands in Claude Code where a startup problem shows up.